# Two APIs, Seven Platforms: A Lesson on Claude's Language Coverage

Multilingual support is Claude's ability to process input and generate output in most world languages that use standard Unicode characters. A developer reaches it through one of two APIs, the Messages API or Managed Agents, and in both it is always on. What varies is which API carries the capability on which platform.

| Platform | Messages API | Managed Agents |
| --- | --- | --- |
| Claude API | Available | Available |
| Claude Platform on AWS | Available | Available |
| Claude Models on Google Cloud (Anthropic managed) | Available | Available |
| Claude Models on Google Cloud (Google managed) | Available | Not listed |
| Amazon Bedrock | Available | Not listed |
| Amazon Bedrock (bedrock-runtime) | Available | Not listed |
| Microsoft Foundry | Available | Not listed |

Each "Available" cell covers all Claude models.

Read down the first column and the pattern is uniform: the Messages API provides multilingual support on all seven platforms. The second column is shorter. Managed Agents carries multilingual support on three platforms, namely the Claude API, Claude Platform on AWS, and the Anthropic managed offering on Google Cloud.

The two Google Cloud rows deserve attention because their names differ only in the parenthetical. The Anthropic managed row shows both APIs. The Google managed row shows the Messages API alone. Saying that a project "runs on Google Cloud" therefore leaves open whether multilingual support through Managed Agents is listed for it.

**Exercise.** A team wants Korean output through Managed Agents. Which platforms list that combination, and what must be switched on?

**Answer.** The Claude API, Claude Platform on AWS, and Claude Models on Google Cloud (Anthropic managed) list it. Nothing needs switching on, since the capability is always on in Managed Agents just as it is in the Messages API.